Lena is a QA engineer writing test fixtures for a retailer's Claude spending importer. Her made-up labels keep failing the importer's checks, and she wants realistic spellings.

The importer consumes result rows from the legacy Claude Enterprise endpoint `GET /v1/organizations/analytics/cost_report`, which needs a `read:analytics` key. Anthropic's example row has these dimension values:

```json
{
  "model": "claude-opus-5-5",
  "product": "chat",
  "context_window": "0-200k",
  "cost_type": "code_execution",
  "inference_geo": "global",
  "speed": "fast",
  "claude_tag_category": "dm",
  "token_type": "cache_creation.ephemeral_1h_input_tokens"
}
```

`context_window` is a pricing tier, `inference_geo` is the inference region, and `dm` means direct messages with Claude in Claude Tag (Claude in Slack). The values show spelling rather than one real row: a field is null unless it is in `group_by[]`, and `token_type` is filled only when `cost_type=tokens`. Lena should add null cases too. New integrations should use `GET /v1/organizations/analytics/cost`.